# Design note: why Claude Code's prompt cache is narrower than the API's

Prompt caching works by matching the start of a request, the prefix, exactly against content the API recently processed. Two layers decide who can share a cached prefix: the rules of the API, and the content Claude Code places in the prefix.

**The API layer.** Organizations never share caches, and some providers also isolate workspaces inside an organization. Within those boundaries, a shared cache requires two requests to agree on model, speed, and prefix.

**The Claude Code layer.** Claude Code puts local details near the start of every request. Its system prompt embeds your auto memory paths, and the conversation begins by announcing the working directory, platform, shell, and OS version. In practice this limits the cache to one machine and one directory, and sessions in two different directories miss each other's entries.

**Inside one directory.** Timing matters. Sessions running in parallel produce matching prefixes, so each can read what the others cached. Sessions run one after another share the prefix only if the git status snapshot taken at startup is the same, because each conversation carries the branch and recent commits from that snapshot.

**Fleets.** The narrow scope comes from prefix content, so part of it can be changed. Agent SDK callers who run fleets of automated processes can move the auto memory location out of the system prompt, which improves prompt caching across users and machines.